**Turning off tracing in the Anthropic TypeScript Foundry SDK**

Some apps register a global OpenTelemetry tracer provider but do not want the Anthropic TypeScript Foundry SDK to create spans with it. Version 0.6.0 (2026-10-14), which introduced native tracing in the client, offered such apps a choice of two ways to opt out. In code, the client accepts an option:

```ts
openTelemetry: false
```

Alternatively, the developer sets `ANTHROPIC_OPEN_TELEMETRY` to `false`, written as `ANTHROPIC_OPEN_TELEMETRY=false`.